**Q: We standardized on the 4.6 generation a while ago and know it well. How far do Sonnet 4.6 and Opus 4.6 stretch as the consulted model?**

Not far. In the advisor tool (beta, Messages API), the consulted model is the advisor and the model running the task is the executor. These two advisors cover few executors:

| Advisor | Executors that accept it |
| --- | --- |
| `claude-sonnet-4-6` | Claude Sonnet 4.6, Claude Haiku 4.5 |
| `claude-opus-4-6` | Claude Opus 4.6, Claude Sonnet 4.6, Claude Haiku 4.5 |

Any other executor, such as Claude Haiku 5.5, Claude Sonnet 5 or Claude Opus 4.7, rejects both with a `400 invalid_request_error` naming the pair. Claude Sonnet 4.6 also can't advise Claude Opus 4.6, although the reverse pairing is valid.